An aquarium's membership team has nearly finished removing the private link that gave Claude access to its annual-pass records. One Kubernetes object keeps showing up after the developer deleted it, on a cluster managed by Argo CD.

This case is covered in the last stage of removing a Claude Enterprise MCP tunnel, where credentials and leftover setup objects are deleted. With Argo CD, an object that stays needs its `argocd.argoproj.io/hook-finalizer` finalizer removed. One way is `kubectl edit`: the developer opens the object and deletes that finalizer entry. If the leftover is the failed setup Job, for example:

```bash
kubectl -n mcp-tunnel edit job mcp-tunnel-setup
```

Afterward, `kubectl -n mcp-tunnel get pods,secrets` should show nothing from the install apart from any renewal pods that stay on Argo CD. An install with a different name uses that name in place of `mcp-tunnel`.